`evaluated_permission` set to `ask` on a Claude Managed Agents tool call means that the client must resolve the call by sending `user.tool_confirmation`. A custom tool's call is resolved with `user.custom_tool_result`. The event stream has no replay, so a drop while an `agent.tool_use`, `agent.mcp_tool_use` or `agent.custom_tool_use` is pending leads to deadlock: the client disconnects, the session idles, the client reconnects and never resolves the call. Fetching `GET /v1/sessions/{id}/events` on each reconnect, deduped by event ID, reveals the pending call.